`CMA_MCP__ALLOWED_HOSTNAMES` and the `mcp` lists of the old release must leave out certain hosts during a rollback of self-hosted Claude Managed Agents. The excluded hosts are those of each `wag` credential, the vault credential for workload authorization grants (beta), and of each authorization server. If a server then can't start because another setting lists those hosts, remove them from that setting too, along with any entry left empty.